Some runs of a podcast show-notes writer get cut off midway. The developer's adapter records these as zeros and stamps "ok" on all the others, and the variant's average looks worse than the finished outputs deserve.

The hillclimb state schema (v2), which hillclimb eval reports are rendered from, treats unfinished runs differently. In a `RepResult`, the record of one repeated run, `status` is present only when the rep is not 'ok', for example 'truncated'. In that case `scores` is the empty object `{}`.

```json
[
  { "rep": 0, "scores": { "accuracy": 8 } },
  { "rep": 1, "status": "truncated", "scores": {} }
]
```

The adapter should omit `status` on good runs and empty the scores on cut-off ones. Truncated rows are counted in the variant's `errors` field, which shows as a "WARNING N not scored" badge and never enters the means.